Employees whose HR records are kept in isolved can reach their own data while working inside Claude. The access is self-service, so an employee can look up a time off balance or a pay history directly, limited to what that person's role is authorized to see. The product that provides this is the isolved People Cloud connector, which appears in the Claude marketplace with an "Add to Claude" link.